**Tabnine and Claude in Amazon Bedrock**

Tabnine, an AI coding assistant, uses Claude in Amazon Bedrock, and Anthropic's case study calls that access key to Tabnine's choice of Claude. Two reasons are given. Running Claude in Amazon Bedrock enables Tabnine to comply with its customers' security practices. Partnering with a trusted infrastructure provider also gives those customers additional peace of mind that their data is safe.